# Worked Example: Starting Zoom Live Transcription in a Meeting

The Zoom plugin in anthropics/knowledge-work-plugins gives a complete integration example for captions in the Windows Zoom Meeting SDK. Its in-meeting handler calls three helper functions in order:

```cpp
void onInMeeting(IMeetingService* meetingService) {
    initializeCaptions(meetingService);
    
    // Check available features
    checkTranscriptionFeatures();
    
    // Start live transcription with translation
    startLiveTranscription();
}
```

The first helper initializes the caption controller, the second checks the available transcription features, and the third starts live transcription with translation. A separate `onIsHost()` handler enables manual captions and calls `assignCaptionPrivilege(0, true)`, which gives the host the caption privilege.

Inside `startLiveTranscription()`, the controller method `StartLiveTranscription()` returns an `SDKError`. The plugin's guide reads `SDKERR_SUCCESS` as started and `SDKERR_SERVICE_FAILED` as a service that failed to start. It reads `SDKERR_WRONG_USAGE` as a feature unavailable in this meeting, and `SDKERR_NO_PERMISSION` as missing host rights or a disabled feature.

The helper then calls `SetMeetingSpokenLanguage(0)` for English and `SetTranslationLanguage(1)` for Chinese (Simplified). To adapt it to German speech with Spanish translation, the arguments become 3 and 7. The remaining common language IDs are 2 for Japanese, 4 for French, 5 for Russian, 6 for Portuguese and 8 for Korean.

Status changes are reported as `SDKLiveTranscriptionStatus` values. `SDK_LiveTranscription_Status_Connecting` (10) means connecting, `SDK_LiveTranscription_Status_Start` (1) means running, `SDK_LiveTranscription_Status_User_Sub` (2) means the user subscribed, and `SDK_LiveTranscription_Status_Stop` (0) means not running.